**Finding the context manager class for Anthropic SDK tracing**

*Which context manager for tracing `@anthropic-ai/sdk` in TypeScript, and where's the import? I expected it to be in `@opentelemetry/api`.*

The class is `AsyncLocalStorageContextManager`, and you import it from `@opentelemetry/context-async-hooks`. What you take from `@opentelemetry/api` is `context`, the object whose `setGlobalContextManager` method installs it:

```typescript
import { context } from "@opentelemetry/api";
import { AsyncLocalStorageContextManager } from "@opentelemetry/context-async-hooks";

context.setGlobalContextManager(new AsyncLocalStorageContextManager());
```

Its purpose in this setup is parentage: with the context manager installed, spans from the Anthropic TypeScript SDK can nest under spans that your application starts. It is one of three global registrations, alongside the tracer provider and the propagator for the `traceparent` and `baggage` headers.